At a mid-sized software company, one group owns the checks that run before a tool is used and another owns what happens when a session stops. Both keep editing the same configuration file in their shared Claude Code plugin, which now has fourteen entries, and the engineering manager wants to know whether it is time to split it.

These entries are hooks, which Claude Code calls when a matching event occurs. The plugin-structure skill in Anthropic's plugin-dev plugin (anthropics/claude-plugins-official) recommends event-based organization for 10+ hooks, different teams managing different events, or complex hook configurations. This plugin meets the first two conditions.

Under that layout, each event type has its own file, for example `pre-tool-use.json` for PreToolUse hooks and `stop.json` for Stop hooks. A build script must combine them into `hooks.json`, because Claude Code doesn't support file references.